**Setting the due date on an investigation ticket**

A customer-support software vendor opens a ticket whenever Anthropic flags something for review. The developer wiring this up has been setting the due date to one week of business days after someone first picks up the ticket, and needs to know what the real deadline is and how to report the result.

These reviews are Safety Cases, and the Safety Cases API (in beta, part of the Compliance API) is how the vendor's own tools can answer them. Once the team has investigated, it responds to tell Anthropic what it found. The response is one request, sent within 7 calendar days of the Safety Case's `created_at`.

Two corrections follow for the ticketing code. The clock starts at `created_at`, whenever the ticket is picked up, and the days are calendar days, so weekends count. The due date should be `created_at` plus 7 days.